On a ski-rental counter's screen, staff type a customer's height, weight and skill level, and the Claude API recommends equipment. Replies walk through each consideration and name the ski length only in the last line, while the queue grows.

The fix is to specify the output shape in the prompt, ideally with an example, such as:

```
Ski length: 165 cm
Model type: all-mountain
Note: one sentence on why
```

Given a shape, the model stops narrating its way to the answer, and since output tokens are written one at a time, fewer tokens mean an earlier finish. The ski length goes first because staff act on it, which makes the early tokens useful. A tight shape can also cut content the task needs, perhaps a caveat for a beginner, so the developer validates the new format on the eval, the test cases used to score quality.